The smb-onboard skill in Anthropic's Small Business plugin tells Claude to describe the capability, and to avoid pitching the platform, when it recommends tools to connect. The skill's reasoning is that owners already know what HubSpot, QuickBooks, Gmail and Calendar do. A recommendation that reads like a product page therefore lands as an ad rather than advice, and the owner tunes out at the point when their attention is needed.